**Incident review: a merged plugin fix that members never received**

*Setting.* A Claude Enterprise organization synchronizes a plugin marketplace from GitHub (source `github`). Content scanning is on, and the affected plugin is organization-owned and unpinned.

*What happened.* An engineer merged a fix, and the synchronization stored it as a new version. The plugin's `latest_version_id` moved to that version, while `served_version_id`, the version members get, stayed on the old one. A monitoring job that watched `updated_at` reported no change. The on-call engineer read the plugin through the Plugins API, saw a `content_scan` of `completed` with `pass`, and assumed the fix had been cleared. They then considered uploading the fix directly.

*Causes.*

- The version was waiting. With scanning on, a version stored by a Git synchronization or saved in claude.ai might be held for its content scan; otherwise it is served at once.
- Storing a waiting version might leave the plugin's `updated_at` unchanged.
- The `content_scan` on the plugin does not describe a waiting version, so the `pass` said nothing about the fix.
- A direct upload was never possible. A synchronized marketplace accepts no uploads, and the API cannot delete its plugins, because the next synchronization would undo either change.

*Corrections.* The monitor now reads the version itself, normally the newest one, with `GET /v1/organizations/plugins/{plugin_id}/versions/{version}`. While scanning is on, a waiting version is served only after its own `content_scan` reads `completed` with `pass` or `warn`, and then it normally goes live without anyone choosing it. The monitor does not poll for the two pointers to match, because a waiting version might never be served, for example when its scan fails or an upload cancels the wait. In this incident the scan had failed, and the team corrected the content in the repository.